**Q: My project has been running a long time and I keep re-explaining old decisions in each new conversation. I think Memory MCP is what the claude-automation-recommender skill suggests for that. Correct?**

Correct. The skill, from the claude-code-setup plugin in anthropics/claude-plugins-official, lists Memory MCP as best for persistent memory across sessions. It is an MCP (Model Context Protocol) server, one of the servers that extend Claude by connecting it to external tools and services. The skill's reference recommends it for long-running projects that need context remembered, for storing user preferences as settings, and for learning patterns to build knowledge. The reference states its value as: "Claude remembers project context, decisions, and patterns across conversations." Your case matches both the long-running project entry and the mention of decisions.